To list only the occasions when Anthropic employees viewed an organization's covered content, query the Compliance API Activity Feed and narrow it by activity type. With curl, the Compliance Access Key goes in the `x-api-key` header:

```bash
curl --fail-with-body -sS -G \
  "https://api.anthropic.com/v1/compliance/activities" \
  --data-urlencode "activity_types[]=anthropic_access" \
  --data-urlencode "limit=50" \
  -H "x-api-key: $ANTHROPIC_COMPLIANCE_ACCESS_KEY" \
  -H "anthropic-version: 2026-10-21"
```

The records returned are Access Transparency events, and the value given to `activity_types[]` to select them is `anthropic_access`.